**The Market Researcher template: what it is and what it produces**

Anthropic's GitHub repository anthropics/financial-services contains a set of managed-agent templates, and one of them, `market-researcher`, lives in the directory `managed-agent-cookbooks/market-researcher`. Its job is sector research. Given a sector or a theme, the agent works through five stages in order: an industry overview, a competitive landscape, peer comps (a set of comparable companies), an ideas shortlist, and finally a research note.

The agent exists in two forms. Analysts can install it as the `market-researcher` Cowork plugin, and a platform team can deploy it as a Claude Managed Agent. Both forms draw on the same source. The template directory is the Managed Agent cookbook, the version meant for creating the agent through `POST /v1/agents`.

Sector research involves third-party reports and materials from issuers. The template regards both kinds of document as untrusted and splits the work into three isolated tiers. The first tier is `sector-reader`. The second holds `comps-spreader` together with the orchestrator. The third is `note-writer`.

The finished deliverable comes from that last tier. `note-writer` saves a Word document at `./out/primer-<sector>.docx`, where `<sector>` is a placeholder in the file name. A `.pptx` file is produced as well, but only if slides were requested.